**Keeping one meeting's updates on one shard**

In a system that creates many Zoom meetings and processes their webhooks across several consumers, the goal is for every update about a given meeting to land on the same consumer shard. Among its distributed coordination and load-balancing considerations, the Zoom plugin's reference `distributed-meeting-fallback-architecture.md` advises reaching that goal through the partition key: split both the command stream and the event stream by `meetingId` or by `hostUserId`.